**Clearing an installed organization skill from the Claude sidebar**

Suppose an organization skill, a set of workflows and knowledge that you installed for Claude on a Team or Enterprise plan, is in your sidebar and you don't need it this month. Switch its toggle off and it disappears from the sidebar. You can bring it back later, because the place you installed it from still lists it: your organization's directory.